`pricing.multiplier` is an optional field in a Claude apps gateway's `gateway.yaml`, with a default of `1`. The spend meter multiplies every metered amount by it, whether that amount comes from list price or from an override row. The value must be greater than 0 and at most 10. Anything above 1 is a markup, which needs Claude Code v2.1.271 or later on every gateway replica. This setting bills 85% of the price:

```yaml
pricing:
  multiplier: 0.85
```